The `org:admin` scope is what an OAuth access token must have in order to call Get Federation Rule, the beta Claude API endpoint that fetches a federation rule by its ID. A token with that scope can come from two places. One is this login command:

```bash
ant auth login --scope org:admin
```

The other is a workload identity federation rule, which mints OAuth access tokens for an external OIDC identity. An Admin API key is not an alternative, because the endpoint does not accept one.